**From $3.36 to $0.57 a session**

An 83% drop in average session cost separated two sets of Claude Sonnet 5 runs on the same job, Anthropic's triage of 20 issues. The expensive set averaged $3.36 USD a session and the cheap set $0.57 USD, each over three runs with `max_tokens` set to 700 and no thinking option specified. The setting under comparison was prompt caching on the Claude API, which was off in the first set and on in the second.